Migrating a library-catalog assistant to Claude Platform on AWS left one loose end: the old script that fetched organization activity sent a secret key with each call, and its maintainer is unsure what replaces it.

On Claude Platform on AWS, the Compliance API Activity Feed, which carries Access Transparency's `anthropic_access` events, is read without a Compliance API key. Each request is signed with AWS credentials instead. The call is a `GET` over HTTPS with this host, path and header:

```http
GET /v1/compliance/activities
Host: aws-external-anthropic.{region}.api.aws
anthropic-version: 2023-06-01
```

The maintainer replaces `{region}` with the region of one of the organization's workspaces and signs the request before sending it. The IAM principal whose credentials sign it needs the `aws-external-anthropic:ListComplianceActivities` action.